**About 330 wasted credits per video**

Roughly 330 credits per video are wasted when voice continuity is built from a voice clone, text-to-speech and lipsync, according to the QuickDesign skill's voice-continuity reference. That makes the chain about twice as expensive as the recommended method, and slower too, at about 12-15 minutes of wall time against about 6-8. The cheaper method needs no extra orchestration and costs approximately one R2V (reference-to-video) generation per segment. It is Seedance 2.0 R2V's `audio_urls` parameter.